**Last time I asked a tool to test one optimization, it handed me twelve. Will `/claude-api latency-optimize` stay on "try caching and a smaller model"?**

Yes. A named idea becomes the scope. The subcommand says in a sentence or two whether each change fits your Claude API code and what it can break, then tries it using the metric, percentile and numbers you supplied. It brings up a different lever in only two cases, once and after yours. One is that the time is going somewhere your idea can't reach, such as tool execution outside the model. The other is that your idea costs money while changes that add no cost move the same part of the task time.